**How to fill in Talking Points & Anticipated Questions**

Part 7 of the pre-meeting template in Anthropic's Claude for Financial Advisors plugin prepares an advisor for the conversation in a client review. The template sets this order.

1. **Check performance first.** When the portfolio trailed its benchmark, lead with an Underperformance point and an honest explanation. Otherwise leave the point out.
2. **Add the research block if the research platform was read.** That platform is the template's source 9, and its block is headed "Research platform — [provider] — For discussion". Only the underperformance point may sit above it. Give one entry per topic searched, exactly as returned and in the order of the searches. Put the read's Sources lines elsewhere: they belong under "Sources and as-of" in the Data Note near the top of the document.
3. **Write the talking points in plain English.** Personal and relationship points stay in part 2, Relationship Signals, and are not repeated.
4. **Add firm insights or trends if they are available.** These cover firm-wide trending topics, sentiment and referral opportunities, and they are kept apart from the household's own "what changed".
5. **Anticipate questions.** Pair each likely client question with a suggested honest framing, in this shape:

```markdown
**Likely questions & framing:**
- *"[Anticipated question]"* → [suggested honest framing]
```

6. **Look for daggers.** If a line in part 7 is marked †, finish with the footnote "† flagged by [platform] for discussion; not a recommendation". Without a marked line there is no footnote.